**Q: I sent 50 test requests but CloudTrail shows far fewer `Decrypt` calls on my customer-managed key. Is encryption broken? This is an Enterprise Frontier Safeguards workspace on Claude Platform on AWS.**

A lower count is expected. After your customer-managed key (your own AWS KMS key, attached to the workspace) takes effect, CloudTrail records `Encrypt` or `Decrypt` calls on it, but there isn't one for each request, so the totals won't line up.

Check the caller instead of the count. Each call that didn't come from your team should have `userIdentity.invokedBy` set to `aws-external-anthropic.amazonaws.com`, which is the AWS service principal your key policy allows. If something else appears there, contact your Anthropic account team. Enterprise Frontier Safeguards is a beta feature.